**Ten minutes into a deploy**

A deploy has run for 10 minutes. The user wants to know how far it got, hears the answer, and decides to cancel. Handling that exchange means acting while the agent's tool calls are still open, which takes a session plus a client that answers its tool calls. The feature that covers it is managing a session with async tools in Claude Managed Agents, a beta that uses the `managed-agents-2026-04-01` header.